**Do I need a separate charting tool to compare grant options? I assumed Claude chat only answers in text.**

No separate tool is needed. When you ask Claude in chat on Claude.ai to show the tradeoffs among your grant options, the chart arrives as part of its answer. Claude can lay the funders out on a risk-reward scatter, a plot that sets each program's chances against its payoff. Filters narrow the chart and its accompanying table at the same time, so both always show the same grants. Claude can also add buttons that convert the picture into a ranked shortlist, which helps a researcher with a long list decide which few applications to write.